**How to turn on Claude Code Review for the first time**

These steps enable Code Review, in which Claude reviews GitHub pull requests, for a Claude organization that qualifies for it. You need the Owner role or the Claude Ship Admin permission.

1. On claude.ai, open **Organization settings > Claude Ship** and turn on the switch under **Review**. Click **Turn on** in the **Turn on Code review** dialog. If the Claude GitHub App is already linked or repositories are already added, no further dialog appears and Code Review is on.
2. If **Connect GitHub** opens, click **Connect** and authorize Claude on GitHub. With GitHub Enterprise Server, select your instance in the dialog before connecting. If **Add a repository** opens directly, your account is already connected.
3. Look for your repositories in the list or by searching. The dialog shows only what the Claude GitHub App can access, so if they are absent, click **Install GitHub App**. It is a button in the dialog when the list is empty; otherwise it is at the bottom of the GitHub organization filter menu. Installing requires a GitHub organization Owner.
4. On GitHub, pick the organization that owns the repositories, choose which ones the app may access, and approve the permissions. Back on Claude, click **Finish connecting GitHub** if it appears, which links the installation to your Claude organization.
5. Return to the admin tab, select repositories your connected GitHub account has write access to, and add them.
6. In **Choose what Claude does on these repositories**, keep **Code review** selected. If **Steward** is selected and editable, clear it unless you also want PR Steward there. Click **Turn on**.